**Q: This feels silly, but I switch between the desktop app and the website and can never find Claude's Settings. How do I get there in each?**

Each has a keyboard shortcut and a menu route.

- **Claude Desktop:** Press `Ctrl+Comma`, or click the top-left menu icon, hover over "File" and select "Settings".
- **Claude in the browser:** Press `⌘⇧,` on macOS, or click your profile icon and select "Settings" from the menu.

If your goal is to connect a remote MCP (Model Context Protocol) server, click "Connectors" in the sidebar once Settings is open. It lists your configured connectors and lets you add new ones.